Reading a small number in `input_tokens` does not show that a cached Claude API request left most of the context window free. The input was split three ways in the response's `usage`, and the window was charged for the sum of `input_tokens`, `cache_creation_input_tokens` and `cache_read_input_tokens`. That split appears when prompt caching is used, a feature that does not release context space.